To see Claude Code usage on Claude Platform on AWS, open the Claude Console and go to the **Usage** page. That page is what AWS platform users turn to in place of the programmatic reporting endpoint. The endpoint in question, which serves daily Claude Code metrics and is offered on the Claude API, is the Claude Code Analytics API.